# Two reasons to relax a default: API keys in the Claude Admin API

Some Admin API requests in a Claude Console organization can alter access, weaken protections, or move data. They are called sensitive actions, and they are normally sent with an access token that has the `org:admin` scope. Out of the box, API keys are shut out of them, and choosing a different type of key makes no difference. Only an admin can change this, by turning on **Allow API keys to perform sensitive actions** on the Security page of the Claude Console.

Two situations justify the change. The first is a tool that has no way to send an access token.

The second is an automated job that has to manage admins: invite one, give a member the admin role, or change or remove one. A token from a federation rule is unable to do this. A token obtained by signing in with the `ant` CLI can, if the person is an admin and, where IP allowlisting is on, uses it from a listed address. With the exception on, the job may use an API key instead. If that key is a personal key or service account key, its linked account must also be an admin.

Either way, the organization accepts a risk, since anyone who finds a leaked key can then perform sensitive actions. Deleting the key may not undo what was done with it. A stranger who used a Console Admin API key to invite themselves as an admin stays an admin after the key is gone. The setting should be turned off as soon as no tool or job needs it.